Producing a quarterly or annual performance report for a client, with portfolio returns, a breakdown of allocation and commentary on the markets, is the job of one skill in Anthropic's anthropics/financial-services repository on GitHub. That skill is named client-report. It is packaged inside the meeting-prep-agent plugin and defined in the file `plugins/agent-plugins/meeting-prep-agent/skills/client-report/SKILL.md`.